Leaving Claude Fable 5.1 for a current model does not require giving up its 1M-token context window or its 128K max output (the synchronous Messages API limit), since four current models match both figures. The base price per million input / output tokens varies widely among them. The lowest starts from $0.10 / $0.50 and belongs to Claude Haiku 5.5. Next comes $2 / $10 for Claude Sonnet 5.6, then $4 / $20 for Claude Opus 5.6, and finally $8 / $40 for Claude Fable 5.2.